Whether an existing computer use integration works with Claude Opus 5.5 depends on the platform. On Amazon Bedrock, the older `computer_20251124` tool continues to work. Sending that same tool to Claude Opus 5.5 on the Claude API or on Claude Models on Google Cloud (Google managed) produces a 400 error. Requests on those two platforms must switch to the toolset named `computer_toolset_20260801`.